**Incomplete input in the TRES Finance wallet upload skill**

The tres-wallets-upload skill, part of the TRES Finance plugin for Claude Code, guides Claude through onboarding on-chain wallets and exchange accounts into Tres Finance. On-chain wallets arrive either as a CSV or Excel file or through manual entry, and the skill prescribes a response for several ways in which that input can fall short.

The simplest gap is having no input at all. If the user has supplied no file and typed no wallets, Claude is told to prompt them to choose one of the two routes: upload a file or use the manual table.

A file can also lack the expected structure. The skill looks for the columns `name`, `address` (or `identifier`) and `network` (or `platform`), with `tags` and `description` optional. When a CSV has no `address` column, Claude is to ask the user to map which column contains the wallet address.

The third gap concerns network names. TRES identifies platforms through an enum called `ParentPlatform`, a fixed list of accepted values. For a network name that is unknown, the skill has Claude fuzzy-match it to the nearest `ParentPlatform` value, display a warning banner, and ask the user to confirm the match.

The last case is an address whose format is invalid. Claude marks that wallet as an error in the preview, the table that the user reviews before confirming. The user must fix the row or remove it before upload.

All four responses involve the user, who supplies the wallets, identifies the column, approves the network match or corrects the row.